The chat feature in a plant-nursery app has run on the same Claude model since launch. Now the owner wants downloadable care sheets made with Anthropic's ready-made PDF package, and the developer has to decide whether the existing model setting can simply be reused.

The PDF package is the `pdf` Agent Skill, one of Anthropic's pre-built folders of instructions, scripts, and resources. Every Skill in the Messages API requires the code execution tool, and that dependency governs the choice of model. The developer should look up the models listed under API support for the code execution tool and use one of them as `model`. If the chat model appears there, it passes that check; otherwise the care-sheet request needs a listed model. The request then names `pdf` in `container.skills` and includes the code execution tool in `tools`.